Luca, a graduate student in genetics, wrote instructions for Claude to draft figure legends in his style. The first legend came out too long and missed the sample sizes, and he is ready to give up on the idea. What he made is a skill, a set of written instructions that Claude opens when a job matches it, and a skill is rarely right the first time. The way to improve it is a short loop. Luca runs the skill, judges the output himself, and rewrites the legend until it is the one he wanted. He then shows Claude that better version and asks what it would change in the skill's instructions. His rewritten legend gives Claude a concrete picture of what better looks like.